**Half a literature review, stopped by a cost limit**

Hana, a materials science postdoc, gave an agent a literature review and a small cost ceiling. It stopped partway. She assumes the searches already done are lost and starts copying notes into a fresh prompt.

Her agent runs on Claude Managed Agents (beta), where the ceiling is a session budget. The `budget_reached` stop is a pause: files, tool state and conversation stay intact. Raising `max_list_cost` above the list cost already consumed lifts the pause, and the session resumes the interrupted turn on its own, from the state it stopped in and with its context intact.

In the Python SDK (`anthropic>=0.121.0`), where `amount` is in cents:

```python
import anthropic

client = anthropic.Anthropic()
BETAS = ["managed-agents-2026-04-01"]

client.beta.sessions.update(
    session.id,
    budget={"type": "limit", "max_list_cost": {"currency": "USD", "amount": "2500"}},
    betas=BETAS,
)
```

This sets a $25.00 cap. A value at or below the consumed cost is rejected with a 400.